**Two entries in the values file, neither with a password**

A fitness-class booking app runs on Kubernetes, and its team is exposing a studio-capacity tool to Claude Enterprise. The network group handed over a gateway address with a username and password embedded in it.

The MCP tunnel Helm chart takes the forward proxy's address twice, once for the setup component and once for the tunnel client:

```yaml
setup:
  extraEnv:
    - {name: HTTPS_PROXY, value: "http://proxy.example.corp:3128"}
tunnel:
  client:
    extraEnv:
      - {name: HTTPS_PROXY, value: "http://proxy.example.corp:3128"}
```

Merge these lines into `values.yaml`. Where a key such as `tunnel` already exists, add to it instead of writing a second one.

The username and password have to stay out of the address, since the pod spec and the Helm history both store that value. When a forward proxy requires credentials, the preferred fix is a rule on the proxy that lets the stack through without them.